Claude Duet, Anthropic's proactive agent app, counted Amin among its early testers. He owns Shahs of Kabob in South Florida, a business with about 110 employees. Amin has used Claude Duet for accounting, customer support, and marketing, and has worked through his invoices store by store. "It brings it all together," he said. "I don't need to open up 100 tabs."